**Counting usage for an automatically resumed turn**

Accounting for a turn that took several requests depends on how many models handled it. With a single model, the Anthropic Python SDK's `BetaAutoResumeMiddleware`, which continues turns that stop early, returns the turn's total in `usage`, so nothing needs to be added up by hand.

When two or more models served the same turn, reading `usage` alone undercounts, because it reflects just the final model. To see every model's share, read `usage.iterations`.